The Claude Sonnet 4.6 to Claude Sonnet 5 migration was one of two upgrades covered by Anthropic's support-desk prompt-audit evaluation, reported on August 8, 2026. Across 44 tickets and six system prompts, auditing the prompt, which means removing patterns written for the older model, took 14% off the cost per ticket on Claude Sonnet 5. Accuracy stayed the same. The differences in accuracy between the Sonnet cases were within noise, so the measured benefit on this migration was the lower cost.